A developer who authenticates at the identity provider can still be turned away by the Claude apps gateway at `/oauth/callback`. The browser page says "Sign-in could not be completed" while the terminal prints `Sign-in was denied in the browser.` To learn why, an operator opens the `session.mint` audit event or finds `token exchange failed` in the gateway log and reads what comes after it. A reason of `user is not a member of an allowed group` is fixed by putting the developer in one of the groups in `oidc.allowed_groups`.